The Appendix of S&P Global's earnings-preview-beta report template sets separate sourcing rules for transcripts and for Kensho search results. A transcript claim needs the verbatim excerpt sentence in italics (`excerpt` class), the transcript name (`transcript-ref` class) and its `key_dev_id`. A Kensho result needs the key finding, the search query used and a clickable URL to the original source:

```html
<a href="[URL]" target="_blank" class="src-url">[Source Title]</a>
```

Management quotes themselves appear as `<blockquote>` elements inside the executive thesis narrative and never under a heading of their own.